**Crop tool or agent skill: a boost for Claude's image work**

Anthropic's crop tool recipe, published at https://platform.claude.com/cookbook/multimodal-crop-tool, shows how to build a tool through which Claude can "zoom" in on the relevant regions of an image. An agent skill can supply the same ability. Presented as a way to push the vision performance of Claude Opus 4.5 and Claude Opus 4.6 further, the technique has produced consistent uplift on image evaluations in testing.